Coming from years of web work, Mei knows how HTTP headers tell a browser how long to keep a page and whether a proxy may share it. Now she is writing a Model Context Protocol (MCP) server for a recipe catalog and wants the same two controls.

MCP, in specification version 2026-07-28, gives cacheable results two hint fields. `ttlMs` is an integer in milliseconds saying how long the client may consider the result fresh, analogous to `Cache-Control: max-age`. `cacheScope` is either `"public"` or `"private"` and says who may cache the response, analogous to `Cache-Control: public` versus `Cache-Control: private`. Her `tools/list` result, identical for every user, could carry these fields:

```json
{
  "resultType": "complete",
  "ttlMs": 300000,
  "cacheScope": "public"
}
```

The value 300000 means five minutes of freshness.